**A data file that blocks a plugin release**

Imagine a release job that bundles a large data file with a plugin and sends it to the Claude Enterprise Plugins API. If content scanning is on and the version's files expand beyond 50 times the stored archive's size, the job receives `400`, and the error text calls the files too repetitive. Deleting the offending file, or cutting it down, is the remedy. This refusal comes from the content scan's repetitive-files limit, and Anthropic may set that limit to another figure.